**Q: I gave Claude a tool that zooms into charts, and every so often the whole run finishes and I get back an empty string. No error, just nothing! What should I do when that happens?**

A run that ends with no text answer usually means the iteration budget ran out mid-zoom. The Python SDK's beta `tool_runner` stops after `max_iterations`, even if Claude was still calling the tool. The Claude Cookbook zoom-tool recipe handles this by giving the model one plain turn with no tools, in which it answers from what it has already seen. Here `transcript` is the list of messages the runner accumulated:

```python
transcript.append(
    {
        "role": "user",
        "content": (
            "You have used your zoom budget. Answer the original question now, "
            "based on everything you have seen."
        ),
    }
)
wrap_up = client.beta.messages.create(model=model, max_tokens=8192, messages=transcript)
```

After budget exhaustion the final assistant message is already in the transcript, so don't append it a second time.